# Decision guide: who gets which question when hiring abroad

The international-expansion skill in the employment-legal plugin of Anthropic's claude-for-legal repository sends questions to four functions. Use the topic of a question to find its recipient and deadline.

**Is it about taxable presence or equity tax treatment?** Send it to tax counsel, always required before the first hire.

**Does it concern running payroll or budgeting contributions?** Finance / Payroll takes it, before the first paycheck.

**Is it a benefits or compensation benchmark?** HR / Total Rewards answers it, before an offer is made.

**Does it turn on local employment law?** It belongs with outside counsel, marked "required — do not skip," through a 13-item briefing request. The items are entity and engagement structure, employment contract requirements, termination, mandatory benefits and employer contributions, restrictive covenants, employee representation, data protection, work authorization, industry-specific rules, contractor risk, equity/incentive compensation, Day 1 compliance, and the top 2-3 surprises for US companies hiring there for the first time, including recent changes.

Two kinds of question show how the briefing absorbs them:

- *"How hard is it to let someone go?"* This falls under termination. Counsel is asked for notice requirements, severance obligations and the documentation standard to set from day one. The practical difficulty is probed through protected-cause standards, social-selection rules in reductions in force (RIFs) and reasonable-notice common-law exposure.
- *"We have no union, so can we ignore collective rules?"* This falls under employee representation. Counsel is asked whether a sectoral collective agreement applies to a non-unionized company, whether works council, union or collective bargaining requirements exist, what headcount triggers them, and what consultation or co-determination rights apply.